**Device events arrive but cloud events don't**

An OpenTelemetry collector may receive Cowork monitoring events from sessions on users' devices while nothing comes from sessions in the cloud, even though the settings saved successfully. A successful save does not show that the URL suits cloud sessions, which have their own requirements, such as a hostname that resolves in public DNS only to public IP addresses. On Team and Enterprise plans, check the value against them in the **OTLP endpoint** field of **Organization settings > Data and privacy**.